The guiding principle of local Model Context Protocol (MCP) server security is to treat a third-party local server as untrusted code that has exactly the privileges you hand it, and to hand it as few as possible. Two kinds of work serve that principle in different ways. Vetting lowers the odds of making a bad trust decision, and containment determines what a bad decision costs.